A podcast producer records interviews over Zoom and wants two things from every call: the sound itself and a running text of what was said. Cameras, slides and chat messages are of no use to her. The developer she hired needs a single number that asks for exactly those two streams.

In Zoom RTMS that number is 9. Each media type has a bitmask value, and types are combined with bitwise OR. Audio has the value 1 and Transcript has the value 8, so `1 | 8` = `9`. The media-types reference in the Zoom plugin for Claude writes it in JavaScript with named constants:

```javascript
const mediaTypes = RTMSManager.MEDIA.AUDIO | RTMSManager.MEDIA.TRANSCRIPT;  // 9
```

The sound arrives on the `audio` event as PCM audio samples, and the text arrives on the `transcript` event as real-time speech-to-text.